An operations analyst, Hana, is preparing a report on which telemetry exports are currently switched on for the support team's workspace. She filters by that workspace and counts every result as active. A teammate then points out that one listed entry is not turned on.

The `workspace_ids[]` filter on the Claude API's List Telemetry Destinations endpoint (`GET /v1/organizations/telemetry_destinations`) selects by workspace coverage, and destinations in either state can match. Appearing in the filtered results therefore does not show that a destination is enabled.

Each destination carries its own `state` object, for example:

```json
"state": {
  "type": "enabled"
}
```

For an accurate count, Hana goes through the `data` array and keeps only the entries whose `state.type` is `enabled`.